To get audit telemetry from the Claude add-in for Outlook into a SIEM (a security information and event management system) or an observability platform, an organization sends it to its own OpenTelemetry collector. Only Enterprise organizations have this option in Claude for Outlook. The add-in itself is also available on Pro, Max, and Team plans, but those three plans have no observability or audit export.